**`workflow_run_open`: which requests return it**

`workflow_run_open` is an error code that accompanies a 400 in Claude Managed Agents (beta). Changing a session's `agent` with `sessions.update()` returns it while any dynamic workflow run is open, whether paused or not. An interrupt doesn't clear that error, since it ends no run. An archive or delete might also be refused with it, in `error.details.error_code`, regardless of the status the session reports.